**Why won't the Security posture page let me re-save an attestation? I'm keeping the same value.**

*I'm only renewing, so I assumed nothing could be lost. The error mentions the comment. Is this a bug?*

It is intentional. When an attestation might carry a comment that is hidden from you, the Security posture page in claude.ai blocks the save, because saving might delete that comment. Keeping the same value does not get you around the block. The page treats a renewal with the existing value exactly as it treats a change to another value, and it refuses both. The page can also refuse saves for unrelated causes with different messages, so check that your message really is about the attestation's comment.